QBR prep, an agent idea in the Agent SDK workshop (anthropics/agent-sdk-workshop), pulls account data and a playbook and then drafts the narrative for a QBR (quarterly business review). The idea works with the workshop's existing tool library and uses three of its tool categories: `support`, `knowledge` and `memory`. The two sub-agents assigned to it are `researcher` and `writer`.